To keep a customer's contract from leaking, one legal AI product restricts what its agents can touch, confining their edits to specified paragraphs. Anthropic's case study describes this narrow reach as deliberate and notes a second measure: zero data retention, which holds across the whole product. Both apply to Spellbook, which uses Claude-powered agents for contract drafting and review.